**I do competitive analysis and keep hearing about IDC Quanta for Claude. Am I right that I could ask it about vendor market share and rankings, not just overall market size?**

Yes. The Claude marketplace listing for the IDC Quanta plugin names vendor revenue, share and rankings among the market intelligence topics it covers, alongside market size, growth and forecasts. You can also ask Claude about IT spending and spending by vertical, about MarketScape positioning, and about competitive strategy. The listing describes the plugin as grounded in live IDC data with cited sources. You need an IDC subscription to use it.